**All the levers for thinking spend on Claude Platform**

*What are my options for keeping thinking costs down, and which ones are enforced?*

There are five:

1. **Lower effort**, so Claude thinks less often and for less time. Hard tasks can lose quality.
2. **Prompt caching**, which bills earlier turns, thinking included, at the cache read rate.
3. **Thinking block clearing**, which removes earlier turns' blocks. Claude loses that reasoning.
4. **`max_tokens`**, which caps each request.
5. **A task budget**, which tells Claude how many tokens an agent loop has.

Just one of these is a hard limit: `max_tokens`, covering thinking and text together in a single request. A task budget helps pace a whole task, but it is a target and not a cap.